**Decision guide: which part of the AccuWeather® plugin fits the question**

AccuWeather® is a weather plugin in the Claude marketplace. Its listing names eight widget features and several kinds of forecast, and the time frame of a weather question is a practical way to choose among them.

*For the weather right now,* the relevant widgets are Current Conditions and the Interactive Radar Map.

*For precipitation at the finest time scale,* the plugin gives access to Minute-by-Minute® precipitation forecasts, and MinuteCast™ is among its widgets.

*For the rest of the day,* two widgets apply. Today/Tonight is one, and the Hourly Forecast, which covers 12 hours, is the other.

*For plans several days out,* the Daily Forecast covers 10 days. A trip next weekend falls inside that window, while a trip three weeks away does not.

*For dangerous weather,* the listing says that the plugin gives access to severe weather notifications, and Government Alerts is one of its widgets.

*For the past, or for what is typical of a place,* the plugin lets users explore historical weather data and climate normals, and it includes a Historical Weather widget. Someone whose travel date lies beyond the 10-day forecast can look here, bearing in mind that records and normals are not a forecast.

*For somewhere far from home,* the listing says that any location worldwide can be searched.